**Four mistaken beliefs about outcomes in Claude Managed Agents**

An outcome in Claude Managed Agents (beta) pairs a task description with a rubric. The agent works, a separate grader scores the result, and the loop repeats until it ends. Developers new to the feature tend to carry these assumptions into their code.

**"I have no rubric, so I should fall back to a plain `user.message`."** Lacking a rubric does not justify dropping the outcome from a session whose job is a deliverable. Give Claude an artifact known to be good, ask for an analysis, and convert that analysis into criteria. Alternatively, write a starter rubric from the task description and tune it afterward.

**"I can stream the grader's thoughts to my users."** The grader's reasoning is not exposed. During scoring the client gets `span.outcome_evaluation_ongoing` heartbeats with the `outcome_id`, which prove activity and nothing more.

**"`max_iterations_reached` means the artifact is frozen."** It means that the grader is done and will not run another cycle. The agent may still revise once more, and the session becomes `idle` after that.

**"An end event always follows a start event."** A `user.interrupt` sent during an active outcome yields a `span.outcome_evaluation_end` event with `result: "interrupted"`, whether or not the grader had begun. If it had not, `outcome_evaluation_start_id` arrives as an empty string, and code that uses it as a dictionary key without a check will look up nothing valid. The reverse assumption, that every interrupt takes effect, also has an exception: when the session is paused at its session budget, the interrupt is accepted and then ignored.